Move to Claude, the option for moving Claude Design projects from the standalone site at claude.ai/design into Claude, was rolling out to paid plans in stages as of Anthropic's December 1, 2026 changelog entry. Its arrival also affects design systems. Once Move to Claude reaches an organization, design systems that have already moved become read-only on the standalone site.